A developer at a small tutoring company has to make the booking app send confirmations and accept replies from parents, and she wants Claude to have help for both directions of mail. The Resend plugin, listed in the Claude plugin marketplace, is made for this kind of work. Its listing describes it as agent skills for working with Resend to send and receive emails. The skills cover five areas: email API integration, an agent inbox, a CLI (command-line interface), React Email components, and deliverability best practices. The plugin also includes the Resend MCP server, so the skills and the server arrive together. Her outgoing confirmations and incoming replies both fall within that scope. To get it, she opens https://claude.com/marketplace/plugins/resend and chooses "Add to Claude".